**When Claude's script misreads a recipe search**

A meal-planning app has a recipe search tool that replies with loosely formatted sentences. Claude writes a script to total the calories across many recipes, and the script fails to pull the numbers out.

The app uses programmatic tool calling on the Claude API, in which Claude calls tools from Python in a code execution container (`code_execution_20260120` or later). Results reach that code as strings, and the code has to deserialize them, meaning turn the text into usable data. The fix has two parts: return string data that Claude can deserialize, and document the output format clearly in the tool description.

A JSON string works well:

```json
{
  "type": "tool_result",
  "tool_use_id": "toolu_01",
  "content": "[{\"recipe_id\": \"R1\", \"calories\": 520}]"
}
```

The description would then say that the tool returns a JSON array of objects with a string `recipe_id` and a numeric `calories`.